The quick checklist in Anthropic's Complete Guide to Building Skills for Claude opens with a "Before you start" stage of four items. The builder should have identified 2-3 concrete use cases, identified the tools needed (built-in or MCP), reviewed the guide and example skills, and planned the folder structure. Anyone wanting a faster start can have the skill-creator skill generate a first draft and then run through the checklist to make sure nothing was missed.